The overview page of `launch-your-agent`, the Claude Code skill that helps a technical founder build on Claude Managed Agents, is meant to stay skimmable. Per the CLAUDE.md file in the anthropics/launch-your-agent repository, the page carries no never-dos (lists of things the agent must never do) and no prose about the audience. It also does not replace the Console, which still covers live observability of the agent.